**How to fill and display a shopping plan under `planning-goals`**

This procedure follows the instructions that the `planning-goals` skill gives Claude in the shopping agent of Anthropic's commerce-agents repository. It begins once the customer's goal has been divided into steps.

1. **Set aside what the customer already has.** Mark such a step as covered. It receives no search and nothing to buy.
2. **Search once per remaining step.** Every step gets a search of its own, and all of the searches go out in a single round.
3. **Size the quantities.** Work them out from the framing facts (the goal, who is involved, where, when and the budget), and write the number used into the plan so the customer can see it.
4. **Choose one pick for each step.** A second option belongs only where the choice costs the customer something either way. Price against durability is the skill's example.
5. **Check stock.** Nothing is planned around an out-of-stock item. Give the step the option that is in stock, or note that the item is unavailable and let the other steps go ahead.
6. **Present the result with `present_plan`.** This tool shows each step as a short label, one line of detail and the step's items. Where a step offers two options, Claude's pick comes first.

Two conditions modify the last instruction. On a framing turn, when only the outline of steps is being proposed, the plan goes out with no items. And when the deployment has registered a presentation tool built for the shape of this plan, that tool replaces `present_plan`, with the same rules applying to it.